**`status_code` 3 in a Zoom RTMS handshake**

A `status_code` of 3 on a failed Zoom RTMS handshake means the signature was generated incorrectly, according to the troubleshooting guide in the Zoom Plugin for Claude. The correct signature is an HMAC-SHA256 computed over the message `clientId,meetingUuid,streamId`, the three values joined by commas. The client secret is the key, and the digest is output as hex.

```javascript
// Message format: "clientId,meetingUuid,streamId"
const message = `${clientId},${meetingUuid},${streamId}`;
const signature = crypto.createHmac('sha256', clientSecret)
  .update(message)
  .digest('hex');
```